Read-only access, granted only after the user approves it inside Movena, is how the Claude marketplace listing describes the terms on which Claude connects to Movena. Those terms apply whether a gym owner or staff member is asking about bookings or a member is asking about their own training. The plugin that operates under these two conditions is called Movena.